An agent with Claude API compaction enabled can still accumulate a large context, because nothing is summarized below the configured threshold. In a Claude Cookbook research-agent run published March 20, 2026, token usage tracked an unmanaged baseline through the first batch of file reads, roughly 165K tokens. The two runs diverged only when a second batch of reads carried context over 180,000 tokens, and at that point the earlier conversation gave way to a summary. The 180,000 figure was the `input_tokens` trigger value of the `compact_20260112` context edit, used with the beta `compact-2026-01-12`.